A freelance backend developer named Tomasz has a project with a `.env` file, a lock file for his dependencies, and some security-sensitive code. He would like Claude Code to stay out of the first two and to check with him before touching the third.

When he asks which hooks to use, the claude-automation-recommender skill from the claude-code-setup plugin points to PreToolUse hooks. Hooks are automatic actions on tool events, and PreToolUse is the type this skill recommends for protection. It ties three of them to what it finds in the repository. If `.env` files are present, it suggests blocking `.env` edits. If lock files are present, it suggests blocking lock file edits. For security-sensitive code, it suggests requiring confirmation.

Because the skill only analyzes and recommends, Tomasz sets the hooks up himself or asks Claude separately to help build them.